Priya maintains an image decoder and wants a model to walk through its C files looking for memory bugs. Her first draft, built on the raw Messages API, has grown into a hand-written `while stop_reason == "tool_use"` loop plus file tools she coded herself.

The Claude Agent SDK removes that layer. One `query()` call is enough: Claude Code runs the explore-read-reason loop on its own, using its built-in `Read`, `Grep` and `Glob` tools. The Claude Cookbook's vulnerability detection agent (Python, `claude-opus-4-7`) hunts bugs this way. Adapted to Priya's tree:

```python
from claude_agent_sdk import ClaudeAgentOptions, query

options = ClaudeAgentOptions(
    model="claude-opus-4-7",
    cwd="decoder",
    allowed_tools=["Read", "Grep", "Glob"],
    disallowed_tools=["Bash"],
)
messages = query(prompt="Find memory-safety bugs in this source tree.", options=options)
```

Priya can delete both her loop and her custom file tools. Pointing such an agent at a real target requires authorization to assess that code.